**Extras loaded from the command line**

Raj set up an approved plugin process for his fintech team, then noticed shell aliases that launch Claude Code with extra plugins, agents and MCP servers passed as command-line options. He considered wrapping the executable in a script that strips those options.

Claude Code has a setting for this. `disableSideloadFlags` rejects four flags at startup: `--plugin-dir`, `--plugin-url`, `--agents` and `--mcp-config`. It requires Claude Code v2.1.193 or later. Raj must deploy it through a managed source, the settings an organization delivers to its developers, because the key is managed-only and does nothing in user or project settings files.

Cloud sessions respond differently. There, Claude Code starts the session and ignores the server-delivered `--mcp-config` servers, with some exceptions, such as those listed in the `disableSideloadFlags` entry of the settings reference.